During code review of a vineyard's harvest-logistics agent, a teammate argues that leaving out an optional setting must be the cautious choice. The pull request creates a Claude Managed Agents vault credential of type `environment_variable` through the API, with no `injection_location`.

On create, the opposite holds. `injection_location` controls which request parts get the real secret in place of the sandbox's placeholder. Omitting the field entirely enables both header and body substitution, the widest setting. Once the object is supplied, any field missing from it defaults to `false`. A header-only credential needs only this inside `auth`:

```json
"injection_location": { "header": true }
```

Adding `"body": false` gives the same result but isn't required. These defaults apply to creation through the API. Updates merge each field individually, and credentials created in the Console are header-only by default.